**I've wired up plenty of email APIs to fire off notifications. Is AgentMail just another one of those?**

No, according to AgentMail's listing in the Claude marketplace. The listing draws exactly this contrast: traditional email APIs are built for one-way notifications, while AgentMail, a service that gives AI agents their own inboxes, is built for two-way conversations. In the listing's description, an agent can read an incoming thread, understand it and respond in context, "just like a person would." So the design goal AgentMail states is an agent that takes part in an email exchange and answers what it receives, rather than one that only sends messages outward.